Moving an organization member listing from Python to Ruby looks like a one-character edit, and that hides a paging difference. In the Claude Admin API, which manages an Anthropic organization, Python's returned iterator pulls in additional pages on its own. Ruby code that reads `.data` sees one page and no more; covering all pages takes `.auto_paging_each`. The accessor chain itself carries over unchanged: Python's `client.beta.organization.users.list(limit=10)` is written `client.beta.organization.users.list(limit: 10)` in Ruby.